Just over a cent per success is the scale of one result Anthropic recorded for agent work: about $0.011 USD for each attempt that passed. The pass rate was 93% of attempts, on a Claude Managed Agents task set containing 79 tasks. Only a single run stands behind these numbers. The effort level was `medium`, and the model was Claude Haiku 5.5, the lowest in cost among the newest Claude models Anthropic measured.